**Managed `Edit` allow rules for Cowork folders**

An `Edit` rule under `permissions.allow` in Claude Code managed settings restores file writes for Cowork in the Claude Desktop app while `allowManagedPermissionRulesOnly` stays set. Add rules for the folders users connect to the managed source Claude Code selects on those machines. On an MDM-managed fleet, that is the MDM policy rather than a separate file.

```json
{
  "allowManagedPermissionRulesOnly": true,
  "permissions": {
    "allow": [
      "Edit(~/CoworkProjects/**)"
    ]
  }
}
```

This example covers a `CoworkProjects` folder in each home directory; replace the path with your own. After deployment, Claude can save files there in a new Cowork session. Absolute paths use the `//` form.